"Before writing — re-read" is a check in the `cold-start-interview` skill of the legal-clinic plugin (anthropics/claude-for-legal). Before the clinic's practice profile is committed to the plugin config, Claude is to go through every captured answer in order, looking for three problems. Contradictions between answers are surfaced together, with a question about which governs. Drifted specifics, such as names, court references or dates that changed, get their final values confirmed. Skipped gaps, such as practice areas without templates, unpopulated flag triggers or a handbook promised but not uploaded, prompt an offer to complete them now instead of leaving them for `--redo`.